**Q: Honestly, what's the point of MCP prompts? Predefined instructions sound too rigid for users who all want different things.**

They are predefined, but they aren't rigid. A prompt in MCP (Model Context Protocol) is a set of user and assistant messages defined on the server, and it bridges the gap between predefined functionality and dynamic user needs.

The predefined part gives Claude a structured starting point for a complex task. The flexible part comes from parameterization: the prompt function accepts parameters, and the values a user supplies are interpolated into the messages. A document formatting prompt shows both sides. The server author writes and tests the instructions for rewriting a document in Markdown, while each user decides which document to apply them to by supplying a `doc_id` argument.